**Q: I set `autoModeClassifierModel` in Claude Desktop on 3P. How can I tell it's working?**

Test it on one device:

1. Quit Claude Desktop and reopen it.
2. Start an **Auto mode** session on a model other than the one you set.
3. Have Claude call a connector tool. If Code shows a card with **Stop** and **Continue**, select **Continue**.
4. Look in your provider's or gateway's logs for requests to the model you set.

No such requests? Open `cli-diagnostics-log.txt` in the diagnostic report. A `verdict` line from your test means your provider reviewed the action, which is expected, since the key only affects Claude Code's built-in safety check. After that check ends for all organizations, the key has no effect in Claude Desktop 19.9903.1 or later.